An admin for a market research summarizer has added and verified an Azure Key Vault key in the Claude Console. She picks a workspace on the Data retention page, but there is no place to choose the key. Her organization has legacy zero data retention (Legacy ZDR).

In such an organization on Claude Platform, the **Encryption key** setting for customer-managed encryption keys (CMEK) appears only after she selects **Standard data retention** for the selected workspace. CMEK calls for a workspace that retains data.

Once the setting shows, she chooses the key and clicks **Save**. A Legacy ZDR organization then has an extra step: clicking **Accept** on the data retention terms. Attaching also involves selecting the checkbox that confirms she has read the CMEK documentation and clicking **Confirm**. The attachment is permanent, so the key can't later be removed from the workspace or replaced.